A developer's automation for removing Claude spending caps fails now and then, and its log shows only "403". She has started matching on fragments of the response text to guess the cause, and the approach feels brittle.

The Claude API offers a precise place to look. The beta Delete Spend Limit endpoint, `DELETE /v1/organizations/spend_limits/{spend_limit_id}`, reports its own error codes as the value of `error.details.error_code` in the response body. Two such codes exist for this endpoint, `sandbox_egress_restricted` and `spend_limits_admin_api_writes_not_enabled`, and both arrive with HTTP status 403. The status alone therefore cannot tell them apart, while the code can.

Her handler should parse the body and branch on `error.details.error_code`. It also needs a fallback path, since this endpoint, like any method in the Claude API, can return the general HTTP errors as well.